`multiagent.multiagent_20261001.workflows` is the attribute of the `anthropic_beta_agent` resource, in the public beta Anthropic Terraform provider, that sets whether a Claude Managed Agents agent can start workflow runs. It has two optional nested attributes. The one named `disabled` has no fields. The one named `enabled` accepts `inline_agents` and `predefined_agents`, both optional, so it can also be written empty.

```terraform
multiagent = { multiagent_20261001 = { workflows = { enabled = {} } } }
```